A secret beginning with `sk-ant-admin01-` appears in full a single time, so it should be copied and stored in a secrets manager when the Claude Console displays it. An organization admin obtains one on the Admin keys page (`platform.claude.com/keys/admin-keys`) after signing in: **Create admin key** starts the process, a name and a key expiration are chosen, and **Add** finishes it. The result is a Console Admin API key.